**Q: A colleague said our "allowlist" might be why she can't get the 10x Genomics extension in Claude. What is that, and where do I check it?**

She means the Desktop Extension Allowlist, a setting in Claude Team and Enterprise organizations that restricts which desktop extensions users can access in the Claude Desktop App. An Organization Owner can check it by navigating to Admin settings > Connectors, clicking the "Desktop" tab at the top, and looking at the "Allowlist" toggle. When it's on, the owner makes 10x Genomics available by adding it to the team. When it's off, all users in the organization can already access the Desktop Extension directory.